**What's `session_thread_id` good for in my client?**

*I see it on events from my Claude Managed Agents (beta) session and haven't used it. Python.*

It links a subagent's tool calls to that subagent's thread, since tool-use events and thread status events both carry it. You need the link because the stream may show only the thread's status when the server closes a subagent's call. Anthropic's reference loop (Python 3.11+, `anthropic` 2.19.0+) removes matching entries from `calls`, its pending tool calls:

```python
def drop_thread(thread_id: str) -> None:
    for call in list(calls.values()):
        if call.session_thread_id == thread_id:
            del calls[call.id]
```

It calls `drop_thread(event.session_thread_id)` on `session.thread_status_terminated`, and on `session.thread_status_idle` when `stop_reason.type` is anything other than `requires_action`.